**Turning off web tools for an offline analysis**

An offline analysis on Claude Managed Agents has no use for `web_search` or `web_fetch`, while the other tools in `agent_toolset_20260401` can stay enabled and run under `always_allow`. Two keys in the toolset entry express this in Python. The setting shared by the whole set goes in `default_config`, and the per-tool exceptions that override it go in `configs`:

```python
"default_config": {"enabled": True, "permission_policy": {"type": "always_allow"}},
"configs": [
    {"name": "web_search", "enabled": False},
    {"name": "web_fetch", "enabled": False},
],
```